When a developer points Claude Code at an LLM gateway (a forwarding layer for model requests) by setting `ANTHROPIC_BASE_URL`, the gateway has to answer at `/v1/messages`. The specification that such an Anthropic-format gateway follows is the Messages API. Gateways fronting Microsoft Foundry or the Claude Platform on AWS implement it as well, although Claude Code reaches those through `ANTHROPIC_FOUNDRY_BASE_URL` and `ANTHROPIC_AWS_BASE_URL`, and the AWS case also needs the `anthropic-workspace-id` header forwarded. It is one of three accepted formats; the other two are Amazon Bedrock InvokeModel and rawPredict on Google Cloud's Agent Platform.